**Claude answered the mention, but unprompted replies didn't return**

You mentioned Claude Tag to wake it up in a Slack channel, it replied, and it still ignores untagged messages. The place to look is the channel's reply setting, because answering a mention never alters it. Check the Configure page, linked in the footer of any Claude reply in the channel, under **How Claude participates**. A value of **Only when @-mentioned** needs to be switched to **Respond automatically** for unprompted replies to come back.